A yoga studio owner on Zoho Books cannot export her profit and loss report this month but still wants a rough figure for the close. The month-end-prep skill in Anthropic's Small Business plugin has a stand-in for when the owner cannot export, needed because the Zoho Books connector has no P&L endpoint. Claude takes invoiced revenue from `list_invoices`, using `date_start` and `date_end` for the month and `response_option=3` to get the summed `total`. It then subtracts recorded expenses from `list_expenses` for the same date range. The result is not a real profit and loss statement, and the skill requires the label *"invoiced minus recorded, not a P&L"* everywhere the number appears, so the studio owner and anyone reading her packet see what it is.